# Claude Desktop on 3P: what it is and how an organization moves to it

On a Claude Enterprise plan, Anthropic hosts the Claude models and keeps the organization's conversation history. The alternative is Claude Desktop on a third-party provider, known as Claude Desktop on 3P. Here the desktop app sends all model inference through a provider that the organization configures, so every prompt and every response passes through that provider. Four kinds of provider are possible: Amazon Bedrock, Google Cloud's Agent Platform (formerly Vertex AI), Microsoft Foundry, and an LLM gateway that the organization runs itself.

Storage and inference are separate matters in this setup. Conversation history, projects, and memory are kept on the user's own computer. Local storage does not mean local processing, though. Prompts, responses, files, and tool outputs still travel to the inference provider.

A migration from Claude Enterprise has two parts. The organization first deploys Claude Desktop on 3P. Each user then copies their own history into it by running a one-time import on their own computer, which brings over chats and projects but leaves uploaded files behind.

The old and new setups can overlap during the move. Claude Desktop on 3P keeps its application data in a directory of its own, which lets it coexist with Claude Enterprise on a single computer. The separation is not total, because the two share a few folders, among them `~/Claude/` and `~/.claude/`.